Marisol's automation at a hotel group gives Claude a new reservations token and cancels the old token at the reservations service in the very next line. She wants to know whether that order is safe for the front-desk team, who ask Claude questions in Slack all day.

The two steps need a gap. Her script uses the Claude Tag API (beta, available on Claude Enterprise plans) to rotate a credential, the bundle entry that lets Claude call a service without seeing the secret. After the `POST /bundles/{bundle_id}/credentials/{id}` request that carries the new secret, Claude starts using it within about a minute, not necessarily at once. She should therefore keep the old token valid, wait a few minutes after the rotation, and only then revoke the old token at the reservations service.